The Conquest MCP Server, which connects Conquest's financial advice engine to Claude, provides 21 tools. Four of them deal with plans as a whole: `create_plan` is for creating a plan, `update_plan` for updating one, `list_plans` for listing plans and `search_plans` for searching them. The full set of tool names appears on the server's listing in the Claude marketplace.